**Marking tools that read from an outside service**

Two tools that do nothing except read from the National Weather Service API can share one set of hints. The example MCP (Model Context Protocol) weather server, in its TypeScript MCP SDK form (2.0.0 or higher), sets `readOnlyHint`, `idempotentHint` and `openWorldHint` to `true` and `destructiveHint` to `false`. A host application should rely on such hints only if it trusts the server, since they guarantee nothing. The four values live in a constant named `weatherToolAnnotations`, which both `get_alerts` and `get_forecast` reference in their registration config:

```typescript
annotations: weatherToolAnnotations,
```